The Slack command below removes Claude Tag, Claude working in a team's Slack, from a channel entirely:

```
/remove @Claude
```

It is the broad option. When the problem is limited to one noisy thread, removal isn't needed: a person can quiet Claude Tag in that thread by saying so in the thread itself, and Claude Tag remains in the channel.